**`kill -KILL -1` in a `Terminating` sandbox pod**

`kill -KILL -1`, run in the `worker` container, ends the processes in a `Terminating` sandbox pod on self-hosted Claude Managed Agents on Kubernetes:

```bash
kubectl -n cma exec cma-sandbox-x7k2p -c worker -- \
  /bin/sh -c 'kill -KILL -1'
kubectl -n cma get pods -l anthropic.com/role=sandbox -o wide
```

Run it in each pod of your session. In another session's pod, it ends that session's work. The second command checks that the pod no longer shows `Terminating`, which matters because a new pod can have the same name. Then force-stop the work item (the session's entry in the environment's queue), and revoke and replace credentials.